Routes outnumber permissions on Claude Models on Google Cloud (Anthropic managed) because one Google Cloud IAM permission may authorize more than one route. `messageBatches.get`, for example, opens both `GET /v1/messages/batches/{message_batch_id}` and its `/results` route. A route having a permission does not mean that every organization can call it, since availability depends on which features are supported for that organization. The totals are 118 routes authorized by 74 permissions.